**Connecting an alert, a deploy and a runbook**

An error-rate alert, a deploy from 20 minutes earlier and a runbook written for precisely that case are three separate clues until something links them. Linking them, and passing a recommended action to the human who is on call, is the task given to the agent in the SRE / Incident Response Agent breakout of Anthropic's `agent-sdk-workshop`. The alerting service in that mock scenario is checkout.